**Q: I suspect our gateway is stripping something Claude Code's auto mode checks need. I grabbed the last request in the logs, but it has nothing auto-mode related in it. Wrong request?**

Probably. A Claude Code session can stop sending the `safeguards` field after a failure, so late requests may not carry it at all. Pull the gateway's logs for the session you tested and locate the first request that arrived at the gateway with a `safeguards` field. That is the one to study. Compare the request, and its response, on both sides of the gateway. Any header value or field that is missing or different on the other side is what your gateway removed or changed.